**Q: I'm writing negative tests for our Claude Tag API client. What statuses should I assert for a garbage channel ID versus a realistic one that isn't ours?**

Assert `400` for the garbage and `404` for the realistic one. The Claude Tag API (beta, Claude Enterprise organizations only) returns `400` when an `id` isn't a valid identifier of its kind. A valid channel `id` that names none of your organization's channels returns `404`, and a valid workspace `id` that names none of your organization's workspaces does the same.

The `id` values in question are those that the API issues: `slch_` for channels and `slws_` for workspaces. Keep the `anthropic-beta` header in place during these tests, because without it every request returns `404` and the results tell you nothing.